An employee whose employer holds rights to the intellectual property in their Contributions has three ways to stand behind a license grant to Anthropic. Permission to contribute on the employer's behalf is one, the employer's waiver of those rights for the Contributions is another, and a separate Corporate Contributor License Agreement signed by the employer is the third. Every Contributor also represents being legally entitled to grant the license. These representations form Section 4, Legal Entitlement, of the Individual Contributor License Agreement v2.2 for Claude for Financial Advisors.